**The wait tool: declared and available**

The wait tool has to satisfy two separate checks whenever `messages` in a Claude Messages API request hold a running result (`status: "running"`) or a late result (one following an earlier result of the same call).

- It needs an entry in `tools`. Otherwise the error is `a request with a running or late result needs an entry for the wait tool`.
- It must still be available after the last message. Otherwise the error is `must leave the wait tool available after its last message`.

The availability check continues to apply once every call has ended.